Sending a new role for a service account's workspace membership in the Claude API overwrites the old role: the value in the request replaces whatever role the account currently holds in that workspace, rather than being added to it. The value travels in the JSON request body of the beta endpoint Update Service Account Workspace Member, in the field `workspace_role`, whose type is `BetaNoBillingWorkspaceRole`. Replacement works only for explicit memberships, not for the implicit default-workspace membership.